**`/.well-known/ai-catalog.json`**

`/.well-known/ai-catalog.json` is the path where an AI Catalog can be published for automated domain-level discovery of Model Context Protocol (MCP) servers, according to SEP-2127 (Final, created 2026-01-21). The catalog links to or embeds MCP Server Cards, which describe remote servers. The path follows the IETF `.well-known` URI pattern (RFC 8615), also used by OAuth 2.0 Authorization Server Metadata (RFC 8414). It is predictable, requires no prior knowledge of server configuration, works with caches, CDNs and load balancers, and is familiar to web developers.